The setup message `the CA that you supply is not usable` continues with the requirement that your certificate authority (CA) has to meet for a Claude Enterprise MCP tunnel. Meeting it may take a new CA. In that case, and only if no install uses the refused CA, have an Owner revoke the refused one. Do the revocation before adding the new CA, because a tunnel holds two CAs at most.